**Questions and answers: finding people in a Claude Enterprise organization with the Admin API**

*In what order does the member list come back?*

`GET /v1/organizations/users` puts the most recently added members first, so last week's new hires appear at the top. The Enterprise Admin API key that makes the call needs the `read:members` scope.

*A help desk ticket gives only an email address. Is it necessary to scan the whole list?*

No. Add the `email` filter to the same endpoint. Letter case is ignored, and common variants of one address are tolerated: a search for `jane+hiring@example.com` finds the member stored as `jane@example.com`.

*What if the member's ID is already known?*

Call `GET /v1/organizations/users/{user_id}`, which returns that single member and also takes `read:members`. Both lookups look like this in the Python SDK, which reads the key from `ANTHROPIC_API_KEY`:

```python
import anthropic

client = anthropic.Anthropic()

for match in client.organization.users.list(email="jane@example.com"):
    print(f"{match.id}: {match.email} ({match.role})")

user = client.organization.users.retrieve("user_01AbCdEfGhIjKlMnOpQrSt")
print(f"role: {user.role}")
```

*Can one key both find a member and sign that member out?*

Yes, if both scopes are selected. Signing a member out everywhere is a beta operation that needs `write:members`, and adding `read:members` lets the same key perform the email lookup. Create that key ahead of time rather than at the moment it is needed.

*The company has three linked Claude Enterprise organizations. Does one `write:members` key cover all of them?*

It does not. A key with `write:members` works only inside the organization where it was created. Three linked organizations therefore need three keys, and each one is created by the primary owner of that organization.